**Log message: `input schema would be rejected by the Anthropic API`**

`input schema would be rejected by the Anthropic API` appears in a Model Context Protocol (MCP) server's log when Claude Code finds a tool whose input schema breaks an API rule but doesn't exclude it. That occurs when feature flag fetching is on and the flags haven't arrived. Claude receives the tool unchanged, so the API may go on to reject the schema. Before Claude Code v2.1.328, such tools also weren't excluded when feature flag fetching was off.